Parcels at a freight forwarder get their tariff categories from a classifier built on the Claude API. The developer removed a long reference table from the prompt, spend fell, and he is ready to merge. His only check was the eval for the company's shipment-tracking chat, which still passes.

That eval covers the wrong traffic. A Claude API cost change is validated by re-running the eval for the traffic class it touches, here tariff classification, and reading two numbers together: pass rate and cost per task. Cost alone misleads, because a failed task still bills its tokens, then the retry, then whatever the failure costs downstream.

When he runs the classification eval, accuracy is lower across repeated trials. A change that saves money and gives back accuracy is not an optimization. He reverts it and records the reason: classifications got worse without the table in the prompt.